Claude Platform on AWS draws its programmatic tool calling models from four families: Fable, Opus, Sonnet, and Haiku. The feature lets Claude call your tools from code in a code execution container, through the Messages API. A developer on this platform picks Claude Fable 5.2, 5.1, or 5; Claude Opus 5.6, 5.5, 5, 4.8, 4.7, 4.6, or 4.5; Claude Sonnet 5.6, 5.5, 5, or 4.6; or Claude Haiku 5.5. No Claude Mythos model appears on its list for the feature.